**Q: For monthly unique users of a skill, I just add up the daily `distinct_user_count` values, right?**

No, because someone who uses the skill on several days appears in each of those daily counts. Ask the Get Skill Usage endpoint of the Claude API for the range instead. With `date`, the `distinct_user_count` field is the number of distinct users who used the skill on that day. With `starting_date` (inclusive) and `ending_date` (exclusive), it is recomputed as an exact distinct count across the whole window and is never a sum of per-day values.

```
GET /v1/organizations/analytics/skills?starting_date=2026-07-01&ending_date=2026-08-01
```

Send either `date` or `starting_date`, not both. The endpoint requires a Claude Enterprise plan and an API key with the `read:analytics` scope.